**Q: What does one entry in the renewal-tracker register actually hold?**

In the renewal-tracker skill of the commercial-legal plugin (Anthropic's claude-for-legal repository), the register is a YAML file with one entry per agreement. An entry identifies the deal with `counterparty`, `agreement` and `signed_date`, and describes the term with `initial_term_end`, `current_term_end` and `renewal_mechanism`. Notice details go in `notice_period_days`, `notice_method` and `transit_buffer_days`. The deadline fields are `cancel_by_calendar`, `cancel_by_effective`, `send_by_effective`, `cancel_by_roll_note` and `cancel_by_provenance`. Commercial data sits in `price_on_renewal`, `annual_value` and `business_owner`, while `clm_id` and `docusign_envelope` link to outside systems if those are connected. There is also a `notes` field, and `status` takes one of four values: active, cancelled, renewed or lapsed.